**Thread helper: the first turn versus the rest**

Anthropic's SDKs include a thread helper for message threads, a beta Messages API feature that keeps a conversation on the server for a short time. On turn one, the helper issues a create request with the conversation, `system` and `tools`. From turn two on, it issues continue requests holding just the new messages, with `system` and `tools` left out. These are the two `thread` values involved:

```json
"thread": {"type": "create"}
"thread": {"type": "continue", "previous_message_id": "<previous id>"}
```

The helper also attaches the `message-threads-2026-08-12` beta header to each request that uses the thread.